While wiring up an agent that lets Claude fill in grant-tracking forms in a web browser, a developer tries to mark the tool definitions for reuse. The marker goes into the settings of one individual member of the toolset, and it isn't accepted there.

For the computer use and browser use toolsets on the Claude API, the prompt caching breakpoint belongs on the toolset entry itself:

```json
"cache_control": { "type": "ephemeral" }
```

The breakpoint then lands after the toolset's definition. A member's `configs` entry can't carry it, because the members load as one definition.

Markers in the conversation need care as well. Within a batch action, `cache_control` on any of the turn's member `tool_use` or `tool_result` blocks takes effect at the end of that batch, so several act as one breakpoint. Each still counts toward the request's limit of four breakpoints, so use at most one in any turn.